Removing a marketplace in claude.ai does more than drop a source of Claude plugins: it also uninstalls the plugins you installed from that marketplace. Restoring things takes two steps, adding the marketplace again and then adding the plugins you want from it. Removal applies to marketplaces you added. When a marketplace's menu says **Managed by your administrator**, you can't remove it.